"Company 101" is what the initiating-coverage skill in Anthropic's financial-services repository calls the company research content produced in Task 1. During Task 5 (Report Assembly), Claude is told to copy all 6,000-8,000 words of that research into the final DOCX report and to use it verbatim. The instructions put this reused material at 40-50% of the report.